**Checks before an MCP access token is issued for an enterprise grant**

Before it returns an access token, an MCP (Model Context Protocol) Authorization Server examines the grant that the client brought from the company's identity provider (IdP). The typical checks cover the token's audience, issuer and expiration, along with its JWT signature, which is verified against the JWKS endpoint of the IdP. The token under examination is the Identity Assertion JWT Authorization Grant (ID-JAG), and validating it is part of supporting Enterprise-Managed Authorization.